# Decision guide: which Claude Code sandbox proxy setting fits the job?

Claude Code runs its own proxy for the HTTP and SOCKS traffic of sandboxed commands. Three keys under `sandbox.network` change that arrangement, and all three are unset by default.

**You want your own filtering rules, request logs, or HTTPS inspection.** Choose `httpProxyPort`, which sends the sandbox's HTTP traffic to an HTTP proxy you run rather than to Claude Code's. The trade-off is that your proxy becomes the filter: Claude Code's domain lists and network prompts stop applying to anything sent there.

**You want SOCKS connections to pass through your infrastructure.** Choose `socksProxyPort`, a local TCP port where your SOCKS5 proxy listens, as in `{"sandbox": {"network": {"socksProxyPort": 8081}}}`. The same handover of filtering occurs. Without this key, Claude Code starts its own proxy for SOCKS traffic.

**You want `mask` credential substitution.** Choose `tlsTerminate`, which that feature requires. The setting is experimental and makes the sandbox proxy terminate TLS so the contents of HTTPS requests become readable to it. Don't pick it expecting content filtering, because TLS termination adds none. When it is absent, the proxy doesn't terminate or inspect TLS. It belongs in user or managed settings, since a repository can't turn it on.

With `tlsTerminate`, one choice remains: which certificate authority to use. Setting it to `{}` generates an ephemeral authority for the session. Supplying the optional file paths `caCertPath` and `caKeyPath` uses yours:

```json
{
  "sandbox": {
    "network": {
      "tlsTerminate": {
        "caCertPath": "/path/to/ca-cert.pem",
        "caKeyPath": "/path/to/ca-key.pem"
      }
    }
  }
}
```